`startupTimeoutSec` is an option for managed local (stdio) MCP servers in third-party (3P) deployments, added in Claude Desktop v1.19367.0 (2026-07-07). The same release raised the default startup timeout from 10 to 120 seconds. The change fixed connection failures that occurred when a server command, for example `uvx` or `npx`, downloads packages on its first run.